Cutting off a Claude Code engine that is already running on an SSH host takes two direct actions: stop the engine's processes on the host, and revoke its credentials in AWS. Changing Claude Desktop's configuration isn't a dependable substitute. The settings that steer new Amazon Bedrock SSH sessions away from the host's AWS profile are `sshHostAllowlist`, `claudeCodeProcessWrapperEnabled` and `inferenceBedrockAwsDir`, and they belong in a place that users can't edit.